A freelance web developer, Elena, has just installed a plugin for putting client projects on AWS and is unsure how to start it. She wonders whether she has to memorize a special command and whether her machine needs anything else first.

The deploy skill of the Deploy on AWS plugin, from the Claude plugin marketplace, is triggered with natural language prompts. Examples include:

```
deploy to AWS
host on AWS
estimate AWS cost
generate infrastructure
```

If a client wants a price first, "estimate AWS cost" is a fitting way to begin, while "host on AWS" suits a project that is ready to go online. There is one prerequisite: the plugin requires the AWS CLI, Amazon's command-line tool for AWS, with configured credentials. Elena should have that in place before she types a prompt.